**Searching the Go SDK for `disable_parallel_tool_use` finds no such field name**

I assumed every Claude API SDK spelled it in snake_case like the Python examples. Is the option missing from Go? We have a PHP service that needs it too.

**Answer:** The option exists in both; only the casing differs by language:

| SDK | Field name |
|---|---|
| Go | `DisableParallelToolUse` |
| C# | `DisableParallelToolUse` |
| PHP | `disableParallelToolUse` |
| Java | `disableParallelToolUse` |

Each corresponds to `disable_parallel_tool_use`, which belongs to the `tool_choice` object rather than the top level of the request. Setting it to `true` limits Claude to at most one tool call per response under the `auto` type, or exactly one under `any` or `tool`. Models without forced tool use return a 400 error for those last two types.